An annotated screenshot is a way to get one specific part of a Claude artifact fixed. An artifact here is the interactive app that Claude has built in the conversation. The person takes a screenshot of it, circles the element that needs attention, and uploads the image to Claude with a brief instruction such as "This part. Fix this." The circle shows which piece the request is about.